A people operations coordinator hears that her finance colleagues plan to use Navan through Claude. She assumes the connection deals only with spending and asks whether any part of it touches human resources information.

Part of it does. The Navan plugin in the Claude marketplace lists two company tools for HR attributes:

```
company___user_getHrAttributes
company___user_getHrAttributeValues
```

The first name refers to the HR attributes themselves, and the second refers to attribute values. These are the only two tools on the listing that start with `company___user_`. Every other listed tool starts with `expense___`, followed by `admin_`, `manager_` or `user_`. To find the pair, she can open claude.com/marketplace/plugins/navan and look at the top of the Tools list, where they are the first two entries.